The Amazon Bedrock version of Enterprise Frontier Safeguards (EFS) is in beta, and that status has a practical consequence. While the beta lasts, some controls on Bedrock can differ from the description in Anthropic's EFS guide, and data retention can differ too. Questions about how either one works on Bedrock go to AWS, which is the party to ask for details.